An agent in Claude Managed Agents is a persisted, versioned object that holds a model, system prompt, tools, MCP servers and skills. It has to exist before any session does, because a session (a stateful interaction with an agent) only points at it by ID. In the TypeScript SDK, `client.beta.agents.create()` makes the agent, and the returned `id` goes into `client.beta.sessions.create()`. The same agent can be reused for later sessions.

```ts
const session = await client.beta.sessions.create({
  agent: agent.id, // from client.beta.agents.create()
  environment_id: environmentId,
});
```